Opening the locally served viewer for a Claude Managed Agents session from a second computer will not work, because the server accepts connections from the CLI's own machine only. If that machine lacks a browser, the terminal view is the option that remains. The viewer page never holds your credentials either: it talks to the `ant` process, and that process calls the API. All of this describes the `--web` flag of `ant beta:sessions connect` (version 1.32.0 or later), whose server listens on `127.0.0.1` until Ctrl+C ends it.